**Q: Two Claude Code notices used to bug me: a vague warning that MEMORY.md got cut off, and a nag about MCP servers needing authentication on every single launch. Did either get fixed?**

Both were addressed in Claude Code 2.1.268. The MEMORY.md truncation warning now reports how many lines were cut and where the cut starts, so you can tell which part of the file was left out.

As for the "N MCP servers need authentication" startup notice, it was changed to announce each server once. It no longer repeats at every launch.